**Q: Surely Claude can load all the data files with one combined `cat` command before writing the S&P Global earnings preview report?**

The skill forbids that. In Phase 7 of `earnings-preview-single`, from the S&P Global plugin in Anthropic's financial-services repository, Claude must read all 11 intermediate files before writing any HTML: the ten data files plus `calculations.csv`. Each `cat` command has to be a separate bash tool call, run one at a time, beginning with `cat /tmp/earnings-preview/company-info.txt` and ending with `cat /tmp/earnings-preview/calculations.csv`. The stated reason is that each file's contents are then individually loaded and visible in the conversation. The skill calls this a blocking prerequisite and says that no file may be skipped.